**One mint, two replays**

Testing whether altered history invalidates earlier reasoning needs a fresh thinking block, a control and an edit. A single-turn conversation produces the block. Sending it back unchanged as the second turn is the control, and sending it back after rewriting the opening user message is the edit. These three short Claude API requests make up the self-test of `drop_block_probe.py`, the Python probe for preserved thinking on models such as Claude Sonnet 5.5. They are ordinary billed calls at the model's normal rates, and whoever pays should approve the cost beforehand.